**Which directories Claude Code counts as critical paths**

A critical path is a directory Claude Code protects from `rm` and `rmdir`. An `rm` or `rmdir` target counts as one when it is any of these:

- the filesystem root
- a top-level directory, meaning any direct child of the root, such as `/usr`, `/etc`, or `/data`
- your home directory
- your working directory or any of its parents

No allow rule approves a removal whose target Claude Code recognizes as one of these directories.